Consider three Claude API apps. One has a two-line system prompt, so a cold cache write costs it almost no time, and the prompt may be under the cacheable minimum. Another builds a different prefix for every user, leaving no common content to cache ahead of time. A third wants to prepare hundreds of prefixes just in case, each a ~1.25× write, which can cost more than the latency it saves. None of them should use prompt cache pre-warming (`max_tokens: 0` requests).